An engineer at a podcast-hosting service exports the last hour of Access Transparency events and checks the file straight away. The command pauses for about a minute, then ends with exit status `3`.

This is how `axt-verify events FILE` treats a pending event. `axt-verify` is Anthropic's verifier for the Access Transparency transparency log (beta), and pending means the event's index lies beyond the latest published checkpoint, the log's signed statement. Unlike `run`, the `events FILE` command has no later run to settle the event. It waits up to a minute for a covering checkpoint to be published. If none arrives, it reports the event as not yet covered and exits with `3`. The engineer should rerun later.

The same event reported as not yet covered on two runs at least a day apart is a verification failure. Escalate it as for status `1`, to the Anthropic account representative or Anthropic support.